You have `photo.png` on disk and a question about it for `claude-opus-5-6`. With the Anthropic Python SDK (0.124.0 or later, no beta header), store the picture in the Claude Files API as a `(filename, content, content_type)` tuple. Next, send a Messages API request whose user content holds the question plus an `"image"` block with a `"file"` source.

```python
image_file = client.files.upload(
    file=("photo.png", open("photo.png", "rb"), "image/png"),
)

response = client.messages.create(
    model="claude-opus-5-6",
    max_tokens=16000,
    messages=[{
        "role": "user",
        "content": [
            {"type": "text", "text": "Describe this photo."},
            {"type": "image", "source": {"type": "file", "file_id": image_file.id}},
        ],
    }],
)
```

This route is unavailable on Amazon Bedrock and Google Vertex AI.